**Asking for a higher spend limit in the app**

A user who has reached, or is near, their own weekly or monthly spend limit on a Claude apps gateway can ask for an increase without leaving Claude Desktop, from version 20.10192.0. Several conditions rule this out: a gateway version without support for the requests, a configuration that lacks `admin_groups` or that sets `blocked_message`, or the user's own membership in `admin_groups`. If none of those apply, the user clicks **Request more**.